**How to enable citations and caching on Claude API search results**

In the Claude Messages API, a `search_result` block supplies your own content to Claude with a source and a title. Two optional fields on the block, `citations` and `cache_control`, control attribution and reuse.

**Step 1: Turn citations on explicitly.** A search result with no citation setting has citations disabled. Set `citations.enabled` to `true`, and Claude attaches citation references to the text blocks of its answer that rely on that result.

**Step 2: Apply the same setting everywhere.** The choice is made for the request as a whole. Enabling citations on some search results and disabling them on others returns an error. Because the default is off, forgetting the field on one block while enabling it on the rest creates that mismatch.

**Step 3: Check for the web search tool.** If the request also enables the web search tool, leaving citations off is no longer an option. Every `search_result` block in that request needs citations enabled.

**Step 4: Cache content that you send repeatedly.** Put `cache_control` on the search result block itself, at the same level as `citations`:

```json
{
  "type": "search_result",
  "source": "https://docs.company.com/guide",
  "title": "User Guide",
  "content": [{ "type": "text", "text": "..." }],
  "citations": { "enabled": true },
  "cache_control": { "type": "ephemeral" }
}
```

This uses prompt caching to keep the block available for later requests, cutting cost and latency when the content repeats. The minimum cacheable lengths and other requirements of prompt caching still apply.

These steps describe the Messages API. In Managed Agents, search results are accepted only in tool results, each block must include `citations` with `enabled` set to `true`, and `agent.message` events don't include citations.